Reviewing a colleague's research chat app, a database administrator searches for the table that stores past conversations shown in the left-hand list. He finds no schema and no migrations.

There is none to find. In the Chat SDK × Claude Managed Agents quickstart (`managed-agents/chat-sdk` in anthropics/claude-quickstarts), the sidebar's data source is `src/sessions.ts`, which lists, creates and replays Managed Agents sessions. A session is the server-side conversation state that Claude Managed Agents keeps, and each chat uses one persistent session.

The app's own server stores nothing. The conversation ID used by `useChat` on the page is a Managed Agents session ID, the sidebar is the sessions API, and transcripts replay from the session's event log. To understand or change how conversations are listed, started or reopened, he should read `src/sessions.ts` rather than look for local storage.